A freelance web designer pays for a Claude Pro plan and runs Claude Code on client sites most evenings. She wonders whether the code she works on in the terminal could end up shaping later Claude models, or whether that only applies to chats.

The answer depends on one choice that Anthropic gives consumer users on the Free, Pro, Max, and Ultra plans: whether to allow their data to be used to improve future Claude models. When that setting is on, Anthropic trains new models on data from the account, and Claude Code usage from the same account is included. Terminal work is therefore not treated separately from the rest of her account. She can review or change the choice whenever she likes at claude.ai/settings/data-privacy-controls.